**Can I request "page 3" of a Workspace's member list in the Claude API?**

*I assumed I could add something like a page number or an offset to the List Workspace Members call, as I do with other REST APIs.*

This endpoint pages with cursors instead of page numbers. A cursor is the ID of an object that marks your position in the list. `GET /v1/organizations/workspaces/{workspace_id}/members` offers three query parameters for paging, and all three are optional:

- `after_id` returns the page immediately after the object with that ID.
- `before_id` returns the page immediately before the object with that ID.
- `limit` sets how many items come back per page.

To reach a later page, take the cursor from one response and pass it in the next request.